# True or false: five claims about self-hosted Claude Managed Agents settings

Test each statement about a self-hosted Claude Managed Agents server before you read its answer.

**"IDs from my server look the same as IDs from the hosted service."**
False by default. The server puts `local` after the prefix, as in `sesn_local_01…`. Give `server.id_marker` (`CMA_SERVER__ID_MARKER`) the value `none` to get the hosted form, `sesn_01…`.

**"The log shows the error message of every failed request."**
False. Messages from `4xx` and `5xx` responses are logged only when `logging.errors` is `true`, and its default is `false`. Before enabling it, note that a message can repeat a value that the client sent. Format and level are separate settings: `logging.format` is `text` (default) or `json`, and `logging.level` is `debug`, `info` (default), `warn`, or `error`.

**"The database settings work with either store."**
False. Among them, only `store.backend` is independent. The rest apply only when `store.backend` is `postgres`.

**"With PostgreSQL, an event recorded by one server reaches a stream on another server quickly."**
True. Each server polls the database for the sessions that its clients are streaming, every `store.event_poll_interval` (default `25ms`), so the event waits about that long at most. Each server's connection pool opens up to `store.pool_max_conns` connections, `24` by default, with `4` as the lowest allowed value.

**"Setting `store.allow_unencrypted_credentials` to `true` always lets me skip the encryption key."**
False. The setting defaults to `false`, and `true` lets a PostgreSQL-backed server start with no key and store credentials as plain text. You still need a key when the database has ever had one, when you run Docker Compose, when `git.allowed_hostnames` is set, or when OAuth credentials are stored without a secret manager.